Anyone granted `roles/claude.viewer` on Claude Models on Google Cloud (Anthropic managed) can download the results of a message batch, just as holders of `roles/claude.user` and `roles/claude.admin` can. The results route, `GET /v1/messages/batches/{message_batch_id}/results`, has no IAM permission of its own. It shares one with the metadata route, `GET /v1/messages/batches/{message_batch_id}`, and that shared permission is `messageBatches.get`.